**Ways to validate input in a Claude Code plugin command?**

The command-development reference in the plugin-dev plugin (`plugin-features-reference.md` in `anthropics/claude-plugins-official`) says commands should validate inputs before processing them, and it names three approaches:

1. Bash validation using grep/test
2. Inline validation in the prompt
3. Script-based validation

The first runs a shell check through the command's bash execution syntax. One of the reference's examples tests whether the file named by the first argument, `$1`, exists:

```markdown
Check file: !`test -f $1 && echo "EXISTS" || echo "MISSING"`
```

The second puts the condition in the command's prompt text itself, and the third hands the checking to a script.